Disk space is tight at a drone-mapping firm, so its engineer uses symbolic links freely in the folders of an agent that sends survey images to client sites. She wonders which links are safe under the file policy shipped with the browser toolset (beta, Anthropic Python and TypeScript SDKs).

Two different checks are involved. For each upload, the SDK resolves the path, follows symlinks, and refuses the file when the result lies outside the upload roots. A link pointing at the image archive elsewhere on disk is therefore refused.

The second check compares directories. `BetaLocalFilePolicy` (TypeScript: `BetaNodeFilePolicy`) raises a configuration error if the download directory is an upload root, sits inside one, or contains one. That comparison can miss a symlink. She has to make sure herself that no link makes the two directories the same or nests one within the other.